`details.plugin_id` in a `409 plugin_name_taken` response points to the plugin to inspect after you resend a failed Create a plugin request in the Claude Platform Plugins API. Get that plugin and apply two tests. It must be yours, meaning its `created_by` is an `api_actor` with your key's `api_key_id`. Its `created_at` must also be no earlier than your first attempt, allowing for a difference between your clock and the server's. If both pass, go on with it. With no `details.plugin_id` or a failed test, handle the response as an ordinary `plugin_name_taken` error.